**Q: If the `post-session` hook on a Claude Code self-hosted runner has its own process group, why do I still need a long grace period?**

Because a separate process group offers no protection against cgroup-wide kills. Those reach everything, including a hook that's mid-run. Two examples are systemd's default `KillMode=control-group` and the `SIGKILL` that Kubernetes delivers to the whole container when `terminationGracePeriodSeconds` expires.

The grace period therefore has to cover the whole drain, the runner's graceful shutdown whose last step runs the `post-session` hook. At startup the runner logs how long it can need, such as `This runner needs up to 80s` at default settings, while the Kubernetes default is only 30 seconds. Self-hosted environments are in public beta on Team and Enterprise plans.